**Q: Zoom Contact Center teams: which scope reads the hierarchy, and which changes who is on a team?**

Reading goes with the classic OAuth scope `contact_center_team:read:admin`. It is associated with getting a team and with listing teams, a team's parent teams, its child teams, its supervisors and its agents.

Changes go with `contact_center_team:write:admin`. For the team itself, the associated APIs are Create a team, Update a team, Move a team and Delete a team. For its people, they are Assign team supervisors, Unassign team supervisors, Assign team agents and Unassign team agents. Both scopes are listed in the classic OAuth scopes reference of the Zoom plugin's oauth skill, in the repository anthropics/knowledge-work-plugins.